`cma-server` is a label that model calls from a self-hosted Claude Managed Agents server can carry in the request body, as the value of `metadata.user_id`. Every server uses the same label, so by itself it identifies no deployment, user or session. Where a call reaches Anthropic, the label lets Anthropic count usage of self-hosted Managed Agents, including when a proxy has removed the `User-Agent` header.